**Managed agent, no geo set on it. Where does inference run?**

It goes wherever the workspace default says. In Claude Managed Agents, an agent whose model configuration has no `inference_geo` pin follows its workspace's default inference geo on each request. Inference geo is the setting for where model inference happens, and the workspace default is `default_inference_geo` in the Claude Console.

So in a workspace whose default is `"us"`, an unpinned agent's model requests run on US-based infrastructure. With a default of `"global"`, they may run in any available geography. To fix an agent's geography at the agent level, pin `inference_geo` in its model configuration. This applies on models that support data residency.